**Reference: the tools in CARTO's Claude marketplace listing**

The listing for CARTO in the Claude marketplace names 24 tools in alphabetical order, from `admin_carto` to `read_workflows`. They are easier to remember when sorted into four groups by subject.

*Spatial analysis.* Three tools belong here: `calculate_isolines`, `calculate_od_matrix` and `geocode`. The first two are the only names in the list that begin with `calculate_`.

*Maps and workflows.* This group has five tools. Two concern maps, `create_map` and `read_maps`. The other three concern workflows: `create_workflow`, `read_workflows` and `read_workflow_components`. Both `create_` names use a singular noun, while all three `read_` names end in a plural.

*Queries and data.* Six tools fall in this group. The two query tools are `execute_query` and `execute_async_query`. The remaining four end in `_data`: `explore_data`, `import_data`, `export_data` and `export_activity_data`.

*Administration and management.* With ten tools, this is the largest group. Six of them share the `manage_` prefix:

- `manage_users`
- `manage_connections`
- `manage_api_access_tokens`
- `manage_oauth_clients`
- `manage_named_sources`
- `manage_data_observatory_subscriptions`

The other four are `admin_carto`, `get_workspace_info`, `organize_projects` and `delete`.

Two names in CARTO's list consist of a single word, `geocode` and `delete`. Every other name joins two or more words with underscores, and the longest is `manage_data_observatory_subscriptions`.